An operations lead at a logistics firm wants to control, from a script, which outside hosts the company's Claude Tag sessions can reach. She needs to know where the Claude API handles this. The answer is the Claude Tag Bundle Domains endpoints, in the beta organization part of the API. They manage the hosts that a Bundle allows or blocks, and each such rule is called a Bundle Domain. All five operations sit under one base path:

```
GET    /v1/organizations/claude_tag/bundles/{bundle_id}/domains              List
POST   /v1/organizations/claude_tag/bundles/{bundle_id}/domains              Create
GET    /v1/organizations/claude_tag/bundles/{bundle_id}/domains/{domain_id}  Get
POST   /v1/organizations/claude_tag/bundles/{bundle_id}/domains/{domain_id}  Update
DELETE /v1/organizations/claude_tag/bundles/{bundle_id}/domains/{domain_id}  Delete
```

Every path contains a `bundle_id`, so her script works on one Bundle at a time. List and Create address the whole collection, while Get, Update and Delete also take the `domain_id` of a single rule.